Keeping Claude's instructions followable in Claude Code takes ongoing editing, including deletion. Each line has to have a justification, and a line without one should be cut, since Claude follows more of a lean file than of a long one. Revision also continues whenever Claude gets something wrong. This is the standard applied to production code, and it is the standard to hold for CLAUDE.md, the file of rules and conventions that Claude reads at launch.